Aisha is the technical cofounder of a small logistics startup. Her engineers already write good requests and review AI output, but she faces larger questions: should AI be involved in the pricing engine at all, and who answers for what gets released?

Those questions belong to the outer loop of the 4D Framework for AI Fluency, which Claude Academy teaches in its AI Fluency for Builders course. The outer loop guides bigger decisions about when and how to use AI, and it is made of Delegation and Diligence. Through Delegation, Aisha decides what AI handles and what stays with her team. Through Diligence, the team owns the final result fully, regardless of AI's role.

Her engineers' everyday requests and reviews fall under the inner loop, Description and Discernment, which guides daily interactions.